**Simple agents or complex ones: which kind of organization wins?**

Anthropic's guide "Building effective AI agents" doesn't pick either side. It says: "The organization that can rapidly iterate between simple and complex approaches as business requirements evolve is the organization that can win." The advantage, in Anthropic's view, lies in the ability to move quickly between the two kinds of approach when the business needs change. The guide's range of approaches runs from single-agent systems that handle focused tasks to multi-agent architectures that tackle complex, multi-domain challenges, and the wording "between simple and complex" covers movement in both directions.